Eleven tools are available when Claude is connected to the Affinity by Canva desktop app. Four have script in their names: `execute_script`, `list_library_scripts`, `read_library_script` and `save_script_to_library`. Two begin with render: `render_spread` and `render_selection`. The remaining five mention the SDK: `list_sdk_documentation`, `read_sdk_documentation_topic`, `search_sdk_hints`, `add_sdk_hint` and `report_sdk_issue`. Together they form the tool set shown on the Claude marketplace for the Affinity MCP server.